Choose self-hosted Claude Managed Agents, in which you host the service as well as the sandboxes, when either of two needs applies. The first is storage: agents, sessions, and session history must be kept on your own infrastructure. The second is the inference provider: model calls must go to Amazon Bedrock, Claude Models on Google Cloud (Google managed), Microsoft Foundry, or a model gateway of your own. When the need is limited to running tools on your infrastructure, self-hosted sandboxes is the right option, and Anthropic runs the service.